Async tools on the Claude API let an application mark a slow tool call as running through the Messages API and supply the outcome later. Fourteen models support the feature there:

- Fable: Claude Fable 5.2, Claude Fable 5.1, Claude Fable 5
- Mythos: Claude Mythos 5.2, Claude Mythos 5.1, Claude Mythos 5
- Opus: Claude Opus 5.6, Claude Opus 5.5, Claude Opus 5, Claude Opus 4.8
- Sonnet: Claude Sonnet 5.6, Claude Sonnet 5.5, Claude Sonnet 5
- Haiku: Claude Haiku 5.5